# Pairing session: why the agent's screen looks frozen

Two developers were watching a streamed, tool-using agent built on the Claude Messages API with Claude Opus 4.7 and thinking turned on.

**Nadia:** The reasoning area stays blank, although my log shows `thinking_delta` events.

**Tomas:** Those events carry whatever the thinking display setting allows. Did you set it?

**Nadia:** No.

**Tomas:** Then it is `"omitted"`, the default on Claude 4.7 and later models and on Claude Mythos Preview. That value gives no text.

**Nadia:** What would give users something to read?

**Tomas:** `"summarized"` delivers a summary of Claude's reasoning. The timing depends on the model: the summary either streams while Claude thinks or shows up after the reasoning ends.

**Nadia:** A summary is more than a status line needs.

**Tomas:** Two beta values are narrower. With `"titles"`, you get short thinking titles that say what Claude is working on, and each delta has one at most. With `"updates"`, you get only the progress updates written between tool calls, and just some models write those.

**Nadia:** The screen also stalls during a tool call with a long argument. Is that the same setting?

**Tomas:** That one is unrelated. By default, the API buffers every key and value of the tool's `input` until it is complete. Events can stop for a while as the value is generated, and then the key and value come out as multiple `content_block_delta` events of chunked partial JSON.

**Nadia:** So I change the display setting for the reasoning area, and I add a spinner for the tool call.